**What state is the Bundle in after the error?**

A failed write raises a practical question: what does the Bundle contain now? For the Claude Tag API, a beta limited to Claude Enterprise organizations, the error code in `error.details.error_code` answers it. A Bundle holds credentials and domain entries, the latter being rules that allow or block hosts.

*The state is unknown.* `create_outcome_unknown` arrives with status `503` when the API couldn't confirm that a new credential was stored. The credential may be there or may not. Repeating the identical request is the prescribed response, and doing so won't produce a second copy.

*The state is already what you wanted.* An attempt to add a domain entry that ends in `domain_already_exists` found an entry with the same `match` and `action` in the Bundle. That entry does what yours would have done, so use it and skip the addition.

*The state is unchanged, and that may matter.* The same code on an update means something less comfortable. The update was refused, so the entry you targeted still applies its old allow or block behavior. Decide whether the matching entry supersedes it, and delete the targeted entry if so.

*The Bundle is full.* Each kind of item has its own code, both with status `400`:

```text
credential_limit_exceeded: the bundle holds as many credentials as it can
domain_limit_exceeded: the bundle holds as many Bundle Domains as it can
```

The first concerns the credential limit and the second the domain limit. "Bundle Domains" is the term that error messages use for domain entries.